**Got `stop_reason` "compaction" and no answer text. Bug?**

*Claude Messages API, `compact_20260112` edit with `pause_after_compaction` on. The response has one block and no reply to the user.*

This is the intended behavior. Threshold compaction (beta header `compact-2026-01-12`) summarizes older context once input tokens reach your trigger. When `pause_after_compaction` is `true`, the API generates the `compaction` block, which carries the summary, and then returns a message whose stop reason is `compaction`.

That response contains only the `compaction` block, so there is no answer text to display yet. The reply comes from a follow-up request: append the response content to your messages as an assistant turn, add any content you want, and call the API again. With the default value of `false`, the API instead continues the response using the compacted context.